A front-end developer at a design agency was building a small dashboard with a colored badge beside each colleague's Claude Academy course, and he had to know how many badge styles to create. His first draft had just two, "done" and "not done."

The Claude API's Academy Enrollments reference shows that two would not cover every case. The `AcademyEnrollmentStatus` type is one of four variants:

```
AcademyEnrollmentStatus =
  AcademyEnrollmentEnrolledStatus
  or AcademyEnrollmentInProgressStatus
  or AcademyEnrollmentCompletedStatus
  or AcademyEnrollmentWithdrawnStatus
```

In plain words, these are enrolled, in progress, completed and withdrawn. An Academy Enrollment is one member's record in one Claude Academy course, so the developer drew four badges, one per variant. That kept "enrolled" distinct from "in progress," and gave "withdrawn" a label of its own instead of folding it into "not done."